**The disruption window and how to prepare for it**

The disruption window of the self-hosted Claude Managed Agents move to Agent Sandbox `v1beta1` runs from the GKE cluster upgrade to the end of the move. Sandboxes, the pods where an agent's shell and file tools run, can stop working anywhere inside it. Preparation has three parts. Rehearse the move on a staging cluster, schedule it for a time with few running sessions, and switch off automated sync, such as Argo CD's, until its source matches your changes.